**Q: No ghost icon when I start a chat in my Claude project. Bug?**

That's expected. The ghost icon turns on incognito mode, which gives you a temporary conversation that isn't saved to your chat history or to Claude's memory, and it's currently available only for chats outside of projects. For a single chat in a project, the alternative is to turn off "Memory" in the "+" menu before you send your first message. Claude then won't use or add to memory in that chat. It isn't the same as incognito, though: a chat with memory turned off stays in your chat history. For a true incognito chat, start a new chat outside the project.